**Atypical results in marketing-claims-review**

The marketing-claims-review skill from Anthropic's claude-for-legal repository covers "results may vary" or atypical results as one of four fact patterns that add a disclosure regime to marketing copy. The pattern arises when the results shown aren't representative. In that case the skill tells Claude to research whether a disclosure is required and, where one is, what form it has to take.